# How to Consume a Stream That Falls Back to Another Model

With server-side fallback, a Claude API beta enabled by the header `server-side-fallback-2026-07-01`, a refused request is retried on a fallback model. On a streaming request the handover is marked by a `fallback` content block. These steps handle it.

1. **Keep reading the same stream.** The retry continues on it, and nothing you have already received is taken back.

2. **Expect a block with no deltas.** The `fallback` block consists of a `content_block_start` and a `content_block_stop`. A handler that waits for delta events between the two gets none.

3. **Handle an early refusal.** If the requested model refuses before producing output, the first event is held until the fallback attempt starts. `message_start` then names the fallback model, the `fallback` block follows, and the answer comes after it.

4. **Handle a refusal partway through.** Here `message_start` carries the requested model's name. The block in progress closes, the `fallback` block is sent, and the fallback model continues.

5. **Record the model that finished.** After a partway refusal, read `to.model` on the last `fallback` block. The `fallback_message` entry in the final `message_delta` gives the same information.

6. **Attribute metadata correctly.** The values of `usage.service_tier`, `usage.inference_geo` and `usage.speed` originate in `message_start` and therefore belong to whichever attempt opened the stream.

7. **Know what the fallback model read.** It continues from the first model's `text` blocks and from no other block of that model's output. The remaining blocks stay in `content`, but the fallback model does not read them, so their presence doesn't mean that they informed the rest of the answer. A request that enables Resumable Messages follows different rules about which blocks stay in `content`.